**Why a crate's hidden ownership token goes unseen**

A Rust author who copies the README convention from a PyPI or NuGet MCP server may find that the MCP Registry (in preview) cannot see the ownership token. The cause is the markdown-to-HTML conversion on crates.io, which strips HTML comments that PyPI and NuGet keep. Anything inside a comment is missing from the HTML that gets validated. For packages with `"registryType": "cargo"`, the `mcp-name:` token therefore has to be plain, visible README text, and this hidden form must be avoided:

```markdown
<!-- mcp-name: ... -->
```